A logistics company wants warehouse staff and finance staff to follow different rules when they chat with Claude. Its developer has been keeping a spreadsheet that maps email addresses to departments, and it goes stale every week.

Inference hooks, available only to Claude Enterprise organizations, already deliver membership data. The AI security server, an HTTPS service that receives governed requests from Anthropic and returns allow or deny verdicts, can read `actor.groups` in the frame (the JSON request body). The field names the groups the user is in, whether they were created in claude.ai or provisioned by the organization's identity provider.

A list holds one object per group, each giving that group's `name`. An empty list means the user is in no groups.

```json
"actor": {
  "type": "user",
  "id": "user_01AbCdEfGhIjKlMnOpQrStUv",
  "email_address": "alice@example.com",
  "groups": [{ "name": "Finance" }]
}
```